**I was about to wrap the `ant` CLI worker in a shell script that catches SIGTERM and marks the job finished. Everyone does that, right?**

Skip the wrapper, since the CLI already covers it. A Claude Managed Agents (beta) self-hosted worker run through the `ant` CLI handles SIGTERM and SIGINT on its own. On either signal it cancels any tool call that is in flight, posts an error result for that call, and marks the work item `stopped`. You add no signal handling.

What remains your job is giving the process time between SIGTERM and any hard kill, because a killed process runs no teardown. Note that this built-in handling belongs to the CLI. An SDK `EnvironmentWorker` installs no signal handlers and has to be canceled by your own code.